**I'm a developer looking at Desktop Commander on the Claude marketplace. What kinds of work is it pitched for?**

The Desktop Commander listing names four main uses. The first, "Build from scratch," means creating features and applications with simple commands. The second is managing development environments, which the listing spells out as setting up servers, configuring systems and handling processes. Third comes managing context and documentation, meaning keeping track of project details and technical specifications. The fourth is exploring existing codebases and projects, so that you can navigate and understand complex repositories. Desktop Commander is an extension that gives Claude access to the files and terminal on your local machine, and all four uses are driven through natural-language requests.